Hannah tests releases for an architecture firm's internal Mac tool, in which staff present drawings and mark them up during Zoom calls. The developers have just moved to a newer version of Zoom's kit, and she has to decide what to recheck before signing off.

The Meeting SDK macOS Guide in the partner-built Zoom plugin for Claude names three areas. Its third piece of practical guidance is "Validate immersive/share/annotation feature paths after each SDK upgrade." For Hannah, this means exercising the immersive path, the share path and the annotation path in the app once the new Zoom macOS Meeting SDK is in place. The advice applies to each upgrade, so these three checks belong on her recurring list and should run again the next time the SDK version changes.